The backend of a concert-venue seating assistant runs on Azure Kubernetes Service (AKS), and its developer wants the pods to call the Claude API using the Azure identity they already have through Entra Workload Identity. Workload Identity Federation fits: the pod presents a token issued by Microsoft Entra ID and receives a short-lived Anthropic access token in return.

Anthropic needs three resources before it accepts that token: a federation issuer for the Entra tenant, a service account, and a federation rule that matches the token's claims. A wizard in the Claude Console creates all three:

1. Go to the Workload identity page at `platform.claude.com/keys/workload-identity`.
2. Click **Connect workload**.
3. Select the **Microsoft Entra** tile.

If the developer prefers automation, the values entered in the wizard can be sent to the Admin API instead.